**Q: My results with Claude Code on an old codebase have leveled off. What would Brendan MacLean say I'm missing?**

Probably recorded context. MacLean, principal developer of the MacCoss Lab's Skyline software, bases his advice on 17 years of onboarding developers and more than a year of applying the same method to Claude Code. He says the to-do lists and plans Claude generates don't persist across sessions. Context is what persists, and it has to be maintained deliberately. In his view, most developers skip this step, which is why their success plateaus. "Understand that Claude can't learn without you recording 'context.' Don't expect magic," he says. "Invest in building and maintaining your context layer. And treat it like any other project artifact: version it, grow it, maintain it."